**Updated a running session. The event I got back is missing most of the config. Did those fields get wiped?**

No. In Claude Managed Agents (beta), the session updated event, `BetaManagedAgentsSessionUpdatedEvent`, carries only the fields that changed. A field that is absent was simply not part of the update, so read the event as a list of changes and not as the full session configuration.

Two more details matter. The event is emitted when an UpdateSession request changed at least one field. And the new configuration applies from the next turn, so seeing the event on the session's event stream doesn't mean that a turn already in progress has picked up the new settings.